**Q: We generate long reports with Claude. On our office network the big ones sometimes die with no response at all, while short prompts are fine. What's going on?**

One possible cause is an idle connection. On a non-streaming Messages request, the Claude API sends the response headers only when the response is complete, so a long generation means a long wait. Some networks might drop idle connections after a period of time, and the request can then fail or time out without receiving a response from Anthropic.

For longer-running requests, use the streaming Messages API, and avoid pairing a large `max_tokens` value with a non-streaming call. In the Anthropic TypeScript SDK, streaming means calling `client.messages.stream()` or passing `stream: true` in the request.